**Comparison: context editing versus the memory tool on the Claude Developer Platform**

Anthropic introduced context editing and the memory tool together on September 29, 2025, when Claude Sonnet 4.5 was its latest model. One feature works inside the context window and the other works outside it.

| | Context editing | Memory tool |
|---|---|---|
| Where it acts | Within the context window | Outside the context window, in a file-based system |
| What it does | Clears stale tool calls and results automatically | Lets Claude store information and consult it later |
| Timing | Acts when approaching token limits | Its directory persists across conversations |

Context editing removes material. It takes out stale content while preserving the conversation flow. According to Anthropic, this extends how long an agent can run without manual intervention, and it raises effective model performance because Claude focuses only on relevant context.

The memory tool keeps material. Claude can create, read, update, and delete files in a dedicated memory directory, and that directory is stored in the developer's infrastructure. An agent can therefore build up a knowledge base over time, maintain project state across sessions, and refer to what it learned earlier, all without holding everything in context.

Storage is a further point that sets the memory tool apart. It operates entirely client-side through tool calls, and the developer manages the storage backend. That arrangement gives the developer complete control over where the data is stored and how it is persisted.